A message history that mentions `get_current_datetime` gives Claude on Amazon Bedrock the tool's name but no explanation of its purpose. If the follow-up request carrying the tool results omits that explanation, the tool references in the history would confuse Claude. The fix is to resend the original tool schemas along with the history, which the Claude Academy Bedrock course treats as crucial and does in Python with `tools=[get_current_datetime_schema]` on its `chat` helper.